A language school lets students book tutors by chatting with an assistant built on the Claude API. When a slot is already taken, the booking function throws an exception, the server ends the conversation, and the student has to start over. The developer considers returning an empty string just to stop the crashes.

An empty reply avoids the crash but gives Claude nothing to act on. In tool use, where Claude calls functions that the application runs, Anthropic recommends handling errors gracefully and returning informative error messages. The purpose is to let Claude adapt.

So the application catches the exception and reports the failure back to Claude in words that explain it, for example: "Tuesday 17:00 with Marta is already booked. Her open slots are Tuesday 18:30 and Thursday 17:00." A message like that names what failed and gives Claude the material to offer the student another time.